The flexible `to_json` approach gives about 90% of the quality of a dedicated schema with 10% of the setup work, according to the Claude Academy course "Claude with Amazon Bedrock." The approach uses one generic tool that accepts any object structure, with the wanted fields described in the prompt to Claude. The course considers this ratio a fit for most use cases that need structured data extraction without schema management overhead, while critical production tasks, complex nested structures and top-accuracy needs keep dedicated schemas.